**Decision guide: starting a tau2-bench sweep in the background**

The eval-audit-and-sweep skill in Anthropic's "Picking the Right Model" workshop has Claude run a sweep runner script over a grid of cells, where a cell is one combination of model, thinking setting and effort level. These questions decide how to launch and supervise it.

*Is the harness's native background launch available?* Use it. Setting `run_in_background: true` on the Bash tool makes the notification fire when the sweep actually exits.

*Are you tempted to type `nohup python sweep_runner.py > out &` into a shell-out tool?* The skill says not to. The trailing `&` makes the shell fork and return exit 0 at once, so a "background task completed" notification appears the moment the sweep begins and can be indistinguishable from a real finish.

*Is `nohup ... &` unavoidable?* Then always run `pgrep -f sweep_runner` before believing any completion signal.

*How large is the run?* The skill notes that the Bash tool has a hard 10-minute timeout that applies even to background tasks. A subset of the grid, such as one model at low concurrency, may finish inside it. The full 14-cell × 3-trial grid usually will not.

*Did the timeout fire?* Relaunch the runner. The skill requires it to be resumable for exactly this case. A cell is "done" only when its results file holds the expected number of simulations, so the relaunch skips finished cells, reruns partial ones and continues without paying again for completed work.